**Worked example: finding answers in the fictional Acme Insurance manual**

Three lookups show how the Acme Insurance auto claims adjudication manual is organized. The manual is an invented internal document, stored as sample data at `cost_optimization/assets/policy_manual.md` in the anthropics/claude-cookbooks GitHub repository. Every form number, dollar threshold, depreciation rate and labor cap quoted below is illustrative, and none is a real insurance rule.

*How much is a two-year-old battery depreciated in a claim paid on a repair basis?* The answer sits among the payout calculation rules, in the depreciation table for wear parts. Batteries lose 20% per year of age up to a maximum of 80%, so two years gives 40%. The neighboring made-up rules cover when deductibles apply or are waived and how to determine Actual Cash Value, which the manual defines as replacement cost minus depreciation.

*What is the body labor cap in Texas?* A second payout table lists hourly labor rate caps by region. TX falls in Region 2, where body labor may not exceed $62/hr without supervisor override.

*What does a glass claim require?* This question belongs to claim intake, where additional documentation is listed by claim type. Glass calls for a photo of the damage, a VIN photo and a glass vendor invoice showing NAGS part numbers. Separate lists cover rental, third-party liability, uninsured/underinsured motorist and personal injury protection claims. Once the lists end, the manual turns to standards for recorded statements and for the sworn Proof of Loss, a form that it requires on all theft claims regardless of amount.